The neighborhood-research bot on a real-estate site runs on Claude Fable 5.1 and searches local news through its own tool, `find_local_news`. To stop unmarked copying in summaries, its developer pasted Anthropic's sample `<example>` block, with its `<user>`, `<response>` and `<rationale>` tags, into the system prompt. He worries that the bracketed search lines in the sample could show up in replies to home buyers.

The sample response starts with two `[web_search: ...]` lines. They should be replaced with the name of the application's own tool, so that Claude Fable 5.1 reads them as templated tool output and not as literal text to emit.

Before:

```text
[web_search: Harbor Bridge closure Riverton Ledger]
[web_search: Harbor Bridge closure Coast Dispatch]
```

After:

```text
[find_local_news: Harbor Bridge closure Riverton Ledger]
[find_local_news: Harbor Bridge closure Coast Dispatch]
```